**Blocked connectors and blocked tools: what Claude Enterprise members see**

The "Blocked" level in custom-role connector permissions looks different depending on what it covers. A connector blocked for a member's role doesn't appear in their connector menu. A blocked tool on a connector that remains visible is grayed out in their connector settings, with the message "This tool is not enabled for your role. Contact your administrator." Role-level connector permissions apply only to members whose role is set to "Custom."